The minimum cacheable length is the size a prompt must reach before prompt caching stores anything. On a Claude message thread (the beta Messages API feature with header `message-threads-2026-08-12`, which holds the conversation on the server), it is measured against the full conversation together with `system` and `tools`. The few new messages in one continue request are not the thing being measured. Below that length nothing is cached, even when each request sends a top-level `cache_control`.